`anthropic.BetaManagedAgentsAgentEvaluatedPermissionAsk` marks a Claude Managed Agents tool call that paused for the client's decision, under `always_ask` or under `auto` with no determination. After a Go client reconnects, such a call may sit in the listed history. If it has no confirmation and no result there, it still needs an answer, sent just as in the regular stream loop. Below, `pausedID` holds the ID of that event and `result` is the allow or deny constant.

```go
_, err := client.Beta.Sessions.Events.Send(ctx, session.ID, anthropic.BetaSessionEventSendParams{
    Events: []anthropic.BetaManagedAgentsEventParamsUnion{{
        OfUserToolConfirmation: &anthropic.BetaManagedAgentsUserToolConfirmationEventParams{
            ToolUseID: pausedID,
            Result:    result,
        },
    }},
})
```